**Q: We have a pile of tiny chores that never get done: stale docs, a config key with its old name, a dependency one version behind. Is Claude Tag any good for these?**

Small, well-understood changes like those suit it well. Describe one in a Slack message, and Claude returns a draft GitHub pull request linked to the thread. Include a definition of done, meaning a sentence that states what finished looks like, so the session can check its own work:

```text
@Claude in acme/data-pipeline, the CSV export docs still describe the old date format. Update them to match the code and open a draft PR. Done means CI is green and the PR links back here.
```

The draft reaches your review queue under Claude's own GitHub identity.